**Noticing an early-lifted usage limit in Claude Code**

A usage limit can be lifted while a Claude Code request is still waiting for its reset under the retry watchdog (`CLAUDE_CODE_RETRY_WATCHDOG`). By default Claude Code doesn't check for this. From v2.1.305 you can have it check, so the request goes out immediately once the limit is found lifted. Supply the shortest allowed gap between checks, in milliseconds, to `CLAUDE_CODE_RETRY_WATCHDOG_USAGE_LIMIT_RECHECK_MS`. Only plain digits between `60000` (one minute) and `10800000` (three hours) work, and a number outside those bounds means no checks.

```bash
export CLAUDE_CODE_RETRY_WATCHDOG=1
export CLAUDE_CODE_RETRY_WATCHDOG_USAGE_LIMIT_RECHECK_MS=60000
```